**Claude Academy feedback: only on full courses, right?**

No, the option is wider than that. According to Anthropic's August 20, 2026 post on its approach to teaching and learning AI, every course, tutorial, and use case in Claude Academy offers learners the chance to share what worked for them and how Anthropic can improve. Someone who completes a single step-by-step tutorial or one use case can therefore comment on it, just as someone taking a course can. Claude Academy is Anthropic's educational resource for learning to use AI, available at academy.claude.com, and Anthropic says it welcomes feedback about what learning works best for each learner.